Results of a cluster-based binder design run reach the working folder while the run is still going, because Claude, as the guide describes it, copies tables and selected models back from the work volume along the way. Afterwards, the objects created on the cluster are removed at the user's request. That removal is limited to objects bearing the run's labels, each deleted by name, and the volume stays until the user says it can go. This behaviour is stated for Route B, including its "Clean up" step, in the Binder Gauntlet guide from Anthropic's anthropics/life-sciences repository.